**Using the web interface while code runs locally**

Some Claude Code users want to work from the web interface while commands execute and files are accessed on their own computer. A cloud session doesn't fit, since by default it runs in an Anthropic-managed virtual machine (VM). The alternative links the web interface to a local Claude Code process, with neither cloud VMs nor sandboxing in the picture. TLS carries the traffic through the Anthropic API, and Anthropic servers hold the transcript while connected, for cross-device sync. The feature is Remote Control.